**`resumption_` and `thread_` error codes**

`resumption_` is the prefix of the codes that Resumable Messages, a Claude Platform beta, places in `error.details.error_code` of a 400 `invalid_request_error` response. The codes are `resumption_request_changed`, `resumption_token_invalid`, `resumption_token_unusable` and `resumption_token_required`. When the Claude API can't resume a turn, it answers with an error and does not begin the turn again. A request on a message thread can instead return a `thread_` code, and those codes have separate fixes.